**Why would my internal MCP servers need OAuth just because the forward proxy inspects everything?**

*They're only reachable through the Claude Enterprise MCP tunnel, so I figured only tunnel traffic could reach them.*

Under full inspection, the forward proxy becomes a possible sender. As soon as the tunnel client's image trusts the proxy's certificate authority (CA), the proxy is able to send its own requests to your MCP servers. For that reason, require OAuth on each server when you choose to inspect all connections.

This setup also needs WebSocket settings on the forward proxy, so include them in your request to whoever runs it. Choose full inspection only if you trust the proxy with both the setup token and the connect token.